**Premise-probing a config lever**

A premise probe is a one-case run that precedes the full eval pass in the `/claude-api hillclimb` loop. It applies when the round changes a config-surface lever instead of prompt content: a model parameter, a tool config, `effort`, or anything else validated server-side at create or call time. The probe confirms that the lever is accepted and, where the response exposes it, echoed back. A loud validation error is the cheap outcome. The expensive one is a runner that degrades the config error into retries or scored zeros and runs the full set anyway.